Building a plugin inventory for a Claude Enterprise organization means covering both what the organization publishes and what members keep in their personal marketplaces. A single Plugins API endpoint reaches both and puts the newest `created_at` first: `GET /v1/organizations/plugins`, which requires `read:plugins`. Python code using the Anthropic SDK can simply iterate, since further pages are fetched automatically. This loop, filtered to organization-owned plugins, continues past the first page:

```python
client = anthropic.Anthropic()

for plugin in client.organization.plugins.list(owner_type="organization", limit=20):
    print(f"{plugin.id}: {plugin.name}")
```